Hannah, a startup's office-and-IT generalist, has never linked a paging service to anything and is gathering whatever information she might be asked for before she sits down to connect PagerDuty to Claude Tag.

The list is short. The Claude Tag PagerDuty connect form has two fields to fill in:

| Field | Value |
| :- | :- |
| Claude's API key | The API key generated in PagerDuty |
| Allowed websites | `api.pagerduty.com`, already preset |

So the one thing Hannah must bring is the key, ideally a general-access read-only key. The second field arrives filled in, and she changes it only if her company's PagerDuty account is on the EU service region, in which case it should be `api.eu.pagerduty.com`. She reaches the form through **Organization settings > Claude Tag > Claude's connectors**, then **Add** and **PagerDuty**.